**Shaping a request for a quick one-label answer**

A sentiment label is short and simple, so a Claude API request for one can be kept lean. Three settings in the Python SDK express that: Haiku (`claude-haiku-5-5`) as the model, a modest `max_tokens` of 1024, and low effort. Effort is set through the `output_config` argument, as `{"effort": "low"}`. Haiku should be used this way only for simple, speed-critical tasks.

```python
label = client.messages.create(
    model="claude-haiku-5-5",
    max_tokens=1024,
    output_config={"effort": "low"},
    messages=[{"role": "user", "content": "Positive or negative: 'Arrived early, works well.'"}]
)
```